Five confirmations open the preflight check for a Zoom Video SDK app on Windows: the integration surface, then required credentials, lifecycle order, event/state handling, and finally cleanup and upgrade posture. Quick probes come sixth, a fast decision tree seventh, and source checkpoints, which point to official and raw docs, come last. These eight parts, in that order, make up the Video SDK Windows runbook (`RUNBOOK.md`) of the partner-built Zoom plugin in Anthropic's anthropics/knowledge-work-plugins repository.